"How many Cowork sessions actually ended up changing a file?" asks Helen, operations lead at a publishing house. A total of edits would not answer her, since one session can hold many. The field that fits is `cowork_metrics.sessions_with_file_edits_count` in the List User Activity response (`GET /v1/organizations/analytics/users`, for Claude Enterprise plans, with an API key that has the `read:analytics` scope).

It counts distinct Cowork sessions containing at least one successful file-edit tool call. When Helen queries a date range with `starting_date` and `ending_date` instead of a single `date`, the number is approximate, with typical error under 2%. It can be null for two reasons: the file-edit metrics are not enabled for her organization, or the row is an aggregated one on which a distinct count cannot be computed.